An electrician running his close from Xero exports sends Claude the two reports it asked for and assumes that money not yet matched to a bill or invoice will show up in them. It will not. In the export fallback of the month-end-prep skill, from Anthropic's Small Business plugin, the Account Transactions report serves as the register, but unreconciled bank lines do not appear in it.

That gap matters because, for a Xero ledger, bank lines still unreconciled at month end are the skill's "needs attention" signal. The skill therefore tells Claude to ask the owner for a third item: the unreconciled count from Xero's bank reconciliation screen. If the electrician cannot supply it, Claude states in the close packet that the count was not available.